Haiku, Sonnet and Opus are the three Claude models that an Agent Skill should be tested with before its author shares it. That is one of four testing items to verify. The others are creating at least three evaluations, trying the Skill in real usage scenarios, and incorporating feedback from the team where that applies. Only the team feedback item is conditional.